Customers of a distribution company owe it more than last year, and a trainee accountant building the cash flow tab cannot remember whether that line takes a plus or a minus.

It takes a minus, according to the sign reference in the 3-statement-model skill, which ships in the model-builder plugin of Anthropic's financial-services repository. An increase in accounts receivable is a use of cash, so it is negative in operating cash flow. The full reference runs as follows:

- Operating cash flow: depreciation and amortization (D&A) and stock-based compensation (SBC) are positive add-backs. An increase in accounts receivable is negative. An increase in accounts payable is positive, because it is a source of cash.
- Investing cash flow: capital expenditure (CapEx) is negative.
- Financing cash flow: debt issuance is positive, while debt repayments and dividends are negative.